**Memory tool eligibility at a glance**

Claude's memory tool, which stores files that persist across conversations, is available on every model. Its data handling status is:

- **Zero data retention:** eligible, with restrictions that apply to Covered Models.
- **HIPAA readiness:** eligible.
- **Applicable endpoint:** `/v1/messages` with the `memory` tool.

Memory storage is client-side. The files sit in infrastructure that you run, and you control data retention for them.